Dana, a freelance web developer, often starts a long refactor in Claude Code and walks off to a client call. She returns to find Claude stopped at a multiple-choice question, having done nothing for an hour.

Those questions come from Claude Code's `AskUserQuestion` tool, and by default they stay open until answered. Dana can let an ignored question close so Claude carries on by setting `askUserQuestionTimeout` to `60s`, `5m`, or `10m`. She can put it in her user `settings.json` or choose a value in the **Question auto-continue timeout** row of `/config`.

The timeout covers only `AskUserQuestion`'s multiple-choice questions. A question asked in a background session, in screen reader mode, or while the session is connected to Remote Control still waits until she answers it.